A lease on a work item in a self-hosted sandbox environment is maintained by recording heartbeats for that item. To send one, the caller puts two string values into a URL path, `environment_id` for the environment and `work_id` for the work item, and makes this request:

```
POST /v1/environments/{environment_id}/work/{work_id}/heartbeat
```

In the Claude API this beta operation is named Record Heartbeat. Direct calls are unnecessary, because the pre-built environment worker shipped in the SDKs and CLI sends the request automatically.